**Role assignment and Configure page entries in the audit log**

For Claude Tag channel managers, who set up Claude in assigned Slack channels, the organization's audit log keeps role channel assignments and Configure page changes. An assignment entry is written when a channel is assigned to a channel manager role or removed from it, and it includes the role and the number of channels before and after. A Configure page entry names the settings a manager saved, such as the default model, repositories, or channel instructions. It records which fields changed, not the values entered. The log is read through the Compliance API.